After a Monday morning rush, Tomás finds machines that his autoscaler started for Claude Code cloud sessions still running at lunchtime. None of them ever received a session, and he has been shutting them down manually.

In a self-hosted environment (public beta, Team and Enterprise plans), the runner is the process that executes those sessions on your hosts, and it can leave on its own. `--exit-if-unused-min <n>` makes it exit after N minutes of polling with no work ever assigned, which is meant for autoscaler scale-down. The default is `0`, which disables the exit.

```bash
claude self-hosted-runner \
  --environment-secret-file /etc/runner/secret \
  --exit-if-unused-min 10
```

The paired variable uses milliseconds, so the equivalent setting is `SELF_HOSTED_RUNNER_IDLE_SHUTDOWN_MS=600000`. A value of `10` in that variable would mean 10 milliseconds. The flag takes precedence when both are set.